**When I POST Plugins to a Claude Tag Bundle, am I right that I'm replacing the whole list rather than appending to it?**

Yes. In Anthropic's beta organization API, a Bundle's Plugins are at `/v1/organizations/claude_tag/bundles/{bundle_id}/plugins`. GET returns the identifiers of the Plugins the Bundle holds, and POST replaces them. The `plugin_ids` field replaces the entire list, null or an empty list clears it, and leaving the field out changes nothing. This request removes every Plugin:

```
POST /v1/organizations/claude_tag/bundles/{bundle_id}/plugins

{"plugin_ids": []}
```

Each Plugin that the update adds must be available to the organization. A Plugin the Bundle already holds can always be kept in the list.